For a portrait photographer's booking tool, the developer wants the simplest possible loop: one tool, and one action handled per round. The question is how to keep such code in step with the requests it sends.

The single-tool agentic loop in Anthropic's tool-using agent tutorial has this shape. In Python it takes only the first `tool_use` block (a tool call) from each Claude API response, and it pairs that with a `tool_choice` setting that disables parallel tool use:

```python
while response.stop_reason == "tool_use":
    tool_use = next(block for block in response.content if block.type == "tool_use")
    # run the tool, append the reply and the result to messages
    response = client.messages.create(
        model="claude-opus-5-6",
        max_tokens=1024,
        tools=tools,
        tool_choice={"type": "auto", "disable_parallel_tool_use": True},
        messages=messages,
    )
```

The same `tool_choice` value appears on the first request, before the loop, and on every request inside it. Code that supports parallel calls must process every `tool_use` block instead.